**Q: I assumed `actor` on an approved spend limit request was the admin who approved it, but I see the employee's name. Which field is which?**

`actor` is the member who asked for the increase, and the approver appears in `resolved_by`. In an example approval made through the Claude Enterprise Admin API (public beta, for Enterprise organizations with usage credits enabled), the fields look like this:

```json
"resolved_at": "2026-05-11T10:05:02Z",
"resolved_by": {
  "type": "scoped_api_key_actor",
  "scoped_api_key_id": "apikey_01ZyXwVuTsRqPoNmLkJiHg"
},
"spend_summary": null
```

There, `resolved_at` carries a timestamp, and `resolved_by` identifies the API key through its `apikey_` ID. The `actor` is a `user_actor` with the requester's `user_id`, `name` and `email_address`. Note that `spend_summary` is null in this approved example, so your parser should accept a null value for that field.